"Account limit reached" appears in Anthropic's Verification Portal when a developer at a language-learning company tries to add a fourth Google Cloud project for its Claude-based tutor. With only three projects of its own on the list, the team is puzzled.

The message concerns linked cloud accounts, the AWS accounts, Google Cloud projects, or Azure subscriptions that an organization has proved it administers. By default, you can link 10 accounts on each cloud. Organizations that are linked together in the portal share that limit. Here, a sister organization linked to this one in the portal already holds seven Google Cloud projects, so the two together have used all 10. The count is per cloud, so the Google Cloud projects don't use up the AWS or Azure allowance. The team can't free a slot alone, because only Anthropic can unlink an account.